**Outbox mock or custom-tool mock: a comparison from launch-your-agent**

When a connector can't be wired yet, Anthropic's launch-your-agent skill, which guides founders in Claude Code through building on Claude Managed Agents, offers two kinds of stand-in.

| | Outbox mock | Custom-tool mock |
|---|---|---|
| When to use it | By default | When the founder wants to feel the interaction live |
| What the agent does | Writes each would-be action as a JSON file | Calls a `custom` tool that has a realistic `input_schema` |
| Where the action appears | `/mnt/session/outputs/outbox/<seq>-<action>.json` | As `requires_action` |
| Unattended running | Works unattended and on deployments | Not suitable for unattended schedules |
| Swap to the real connector | Add the MCP server to `mcp_servers`, a vault credential and an `always_ask` gate, then remove the outbox instruction | Replace the custom tool with the real `mcp_toolset` entry |

The two differ mainly in whether a reply is needed. An outbox file uses the payload shape of the real call, and the founder can read the collected files like a queue of "what it would have done." A custom-tool call has to be answered during the session with a stubbed `user.custom_tool_result`, for example:

```json
{"ok": true, "id": "mock_123"}
```

Every such call blocks until something answers it, and this is the skill's reason for keeping the custom-tool mock off unattended schedules. The skill recommends it for shaping the agent's tool-call behaviour while the founder watches. For the outbox, the skill says that the payloads already being written map 1:1 onto the real tool's arguments when v1 brings in the real connector.